Months after a quote went out, a new estimator inherits the account and has to revise it without knowing what her predecessor relied on. The quote-build skill in the Claude for Manufacturing plugin keeps an operation record with each quote. Revisions re-derive from it, and it is also kept because someone will one day ask how good the estimates were.

Per operation, it holds the part, the revision priced to, `op_seq`, work center, machine class, rung (the level on the skill's 1–4 hours ladder), path (the method used) and cutting data basis. It holds setup and run as low, expected and high with units, the quantity breaks they were priced at, and every source cited. It also stores the geometry estimate's `document_ref` and approval state, and the date derived.